Lena sells handmade ceramics online. On her phone are shots of new mugs and two customers talking about their orders, and she needs a brief promo for Reels. She has no idea what the opening line should be.

The Descript plugin for Claude includes create-social-ad. Its Claude marketplace listing says it makes a 15 to 60 second ad or promo for Reels, TikTok, Shorts, or LinkedIn from the user's own footage, product shots, or testimonials. Lena's mug shots and customer clips are that kind of material. The listing also gives the sequence: create-social-ad writes the hook, meaning the attention-catching opening, and the on-screen text, and then it cuts the ad. That covers the opening line she was stuck on. She asks for the promo in Claude, from which the Descript editor is directed.